`tunnel-connect`, `tunnel-ca`, `tunnel-tls` and `mcp-tunnel` are Kubernetes Secrets to preserve after installing a Claude Enterprise MCP tunnel. Don't delete `tunnel-connect`. Keep `tunnel-ca` or `tunnel-tls` for as long as `values.yaml` names it. With the "Setup token" or "Your own CA" option, keep `mcp-tunnel` too, because it holds the certificate authority (CA) key that renews the server certificate.